**Q: Self-serve Enterprise plan. Is Claude Code an add-on purchase?**

It is not an add-on. New Enterprise plans and self-serve Enterprise plans have a single seat type, the Enterprise seat, and Claude Code comes with it. Nothing more has to be bought, so anyone who holds an Enterprise seat can go straight to installing the command line tool and authenticating with the Enterprise account.

Two caveats apply. Older Enterprise plans work differently, because there Claude Code comes only with Chat + Claude Code seats or Premium seats. And on a HIPAA-ready Enterprise plan, the seat includes Claude Code, but Claude Code is not covered under the HIPAA-ready offering.